**What happens on Claude Opus 5.5 or Claude Sonnet 5.5 if my code modifies earlier messages and replays the thinking blocks?**

Both models run the same prefix check as Claude Fable 5.1: the Claude API verifies that the conversation before each replayed `thinking` block is unchanged. The result of an edited history depends on `prefix_mismatch_behavior`:

- With `"error"`, the request is a 400.
- With `"drop_block"`, the affected block is dropped with the reason `prefix_binding_mismatch`.
- With the field unset, you get a `thinking_mismatch_allowed` entry.

This was observed on 2026-09-23 for Claude Opus 5.5 and on 2026-09-29 for Claude Sonnet 5.5. One exception: Claude Sonnet 5.5's thinking type `"between_tools"` has no `drop_block`. Changing only the request's `model` field is not an edit and never fails this check.